A customer-managed encryption key (CMEK) can turn on Access Transparency when it is attached, but the effect does not extend to other organizations under the same parent organization. Access Transparency is the feature that records human views of covered content by Anthropic personnel. If organizations A and B share a parent and A attaches a key, that action does not turn the feature on for B.